**Passing validation once does not settle an agent's geography**

An agent that was saved successfully in Claude Managed Agents, and whose session started without trouble, can still be stopped later on geography grounds. Saving and session creation are only two of three checkpoints; the third is each individual turn. At all three, the geography pinned in the agent's `model` object under `inference_geo` must be allowed by the workspace. A workspace that drops the pinned value therefore causes live sessions to refuse their next turns. The list being consulted each time is the workspace's `allowed_inference_geos`.